**Our tag key exists, and the value I'm sending looks perfectly well formed, but the Claude Admin API rejects it with `tag_value_not_on_list`. What list is it talking about?**

Some tag keys take only values from their own list, and yours is one of them. In the project tags beta (beta header `ce-project-tags-2026-10-09`), the `400` error code `tag_value_not_on_list` means that the value you sent isn't active on that key's list.

The fix depends on why it isn't active. If the value isn't on the list, add it, then set the tag on the project again. If the value is archived, have an owner restore it before you resend the request.